# Design note: where each tool property is declared in the Anthropic Ruby SDK

A tool in the Ruby SDK is a subclass of `Anthropic::BaseTool`, and each part of the tool definition sent to the API has one origin in the class:

| Definition property | Origin |
|---|---|
| `name` | Derived from the class name |
| `description` | `doc` |
| `input_schema` | `input_schema` |
| All others | `tool_options` |

The last row covers properties such as `strict`, `cache_control`, `defer_loading`, `allowed_callers`, `eager_input_streaming` and `input_examples`.

```ruby
class Calculator < Anthropic::BaseTool
  doc "i am a calculator and i am good at math"
  input_schema CalculatorInput

  tool_options strict: true, cache_control: {type: :ephemeral}

  def call(expr)
    expr.lhs.public_send(expr.operator, expr.rhs)
  end
end
```

`CalculatorInput` stands for the tool's input schema, defined elsewhere. In this class, `strict: true` guarantees schema-conformant tool calls, and `cache_control: {type: :ephemeral}` puts a prompt-caching breakpoint after the tool.

## Options travel with the tool

Because the options belong to the class, call sites don't repeat them. They are sent every time the tool is passed in `tools:`, and that holds for `create`, for `stream` and for the beta tool runner.

## Options accumulate

A second `tool_options` call merges into whatever was declared before it rather than starting over. Inheritance follows the same idea: a subclass begins with its superclass's options. Settings shared by many tools can therefore sit on one base class, and each subclass declares only its additions.